A junior lawyer realizes that an entry he logged last month gave the wrong date for a hearing. His first instinct is to open the event log, overwrite the date and move on.

The Litigation Counsel Plugin (`litigation-legal` in the anthropics/claude-for-legal GitHub repository) asks for a different fix. Each matter's events are kept in `history.md`, a log that is append-only in practice, with past entries treated as record. According to the plugin's `matters/_README.md`, a wrong past entry should not be edited. Instead, a new entry is appended that references the old one and corrects it. The README's reason: "The record of the correction is as important as the correction itself."

He therefore leaves last month's entry untouched and adds a new one to `history.md` that points to the mistaken entry and states the right date. The log then shows both the error and its correction.